The Code with Claude session "Getting more out of Claude Platform" includes prompt caching among the subjects of its live demos. Anthropic's description tells attendees that they will "see what great prompt caching looks like." Prompt caching is the first capability that the description names, ahead of three techniques for long-running agents (tool search, programmatic tool calling and compaction) and the advisor strategy.